Once a week, the tech lead at a legal-research startup pastes an inventory of the team's agents into a chat channel. He needs only each agent's ID, name and model, so he has been dumping the full list and trimming it with a throwaway script.

The Anthropic CLI, `ant`, does the trimming itself:

```sh
ant beta:agents list --transform '{id,name,model}' --format jsonl
```

`--transform` takes a GJSON path, and `{id,name,model}` is an object projection: it builds a smaller object that holds just those three fields. On list endpoints the path runs on each item, so every agent gets the same projection. `--format jsonl` selects JSON Lines output, the form to use when a script reads a list. Agents are a beta resource, and the `beta:` prefix makes `ant` send the right `anthropic-beta` header automatically. List endpoints paginate on their own, and `--max-items N` caps the total.